The endpoint `/v1/messages` stands alone in the list of applicable endpoints for the data handling terms of fine-grained tool streaming, the Claude feature that streams tool input without server-side buffering. Those terms consist of two statuses. HIPAA is Eligible, and zero data retention is Eligible with restrictions applying to Covered Models. No second endpoint appears in that list.